**`temperature`, `top_p` and `top_k` on Claude Sonnet 5.5**

`temperature`, `top_p` and `top_k` are request parameters that Claude Sonnet 5.5 (`claude-sonnet-5-5`) does not accept at non-default values. The Claude Messages API rejects such a request in the same way that it rejects the legacy thinking form `thinking={"type": "enabled", "budget_tokens": N}` on this model. The restriction is not tied to extended thinking: it applies with or without thinking in use.